As an application returns tool results to Claude through the Messages API, its input tokens can grow with each result. A developer who wants to pay less for those input tokens has two approaches to learn from Claude Academy's course "Tool use with the Messages API", which is intended for people whose tool use already works. One is prompt caching, and the other is programmatic tool calling.